"Yes, but delete it afterwards" does not authorize saving a portfolio to the analytics platform, because the plugin has no tool that deletes one and the condition can't be met. Claude is told to say so in a line and go on without saving. A condition Claude is able to honour is different: if the advisor agrees provided a named proxy is used or a position is excluded, the save goes ahead with that condition. These rules for conditional consent belong to the portfolio-rebalance-review skill of Anthropic's Claude for Financial Advisors plugin.